**Does the tuple for a Claude file upload go content first or filename first? I can never remember.**

Filename first. In the Anthropic Python SDK, the tuple form of the `file` argument to `client.files.upload()` has three items in a fixed order: `(filename, content, content_type)`.

```python
from anthropic import Anthropic

client = Anthropic()

client.files.upload(
    file=("notes.txt", b"meeting notes", "text/plain"),
)
```

A tuple is only one of three accepted forms, so you may not need it. The same argument also takes a `PathLike` object, such as a `pathlib.Path` that points to a file on disk, and a `BinaryIO` file-like object, which is a Python object that you read bytes from. The tuple is the form in which you state the filename and the content type yourself.